`/ip-legal:clearance`, the first-pass trademark triage skill in the ip-legal plugin of Anthropic's claude-for-legal repository, does not address foreign local-law bars. It gives two examples of such bars: phonetic similarity standards in Japan and translation-of-foreign-equivalents in the EU. When a foreign jurisdiction is in scope, the most the skill does on these questions is flag that foreign analysis is required.